`input_tokens` (regular input), `cache_creation_input_tokens` (cache writes), `cache_read_input_tokens` (cache reads) and `output_tokens` (generated output) are the four usage meters to look at when checking prompt caching on the Claude API. A developer testing with two byte-identical requests should display all four for both responses, leaving none out for either call. Printing that full set is one of the jobs of a cache probe script.